**`klaviyo-email-and-sms-coordination`**

`klaviyo-email-and-sms-coordination` is a planning skill in Klaviyo Skills – Automations.app, a plugin in the Claude plugin marketplace. It plans coordinated email and SMS touches in Klaviyo. The listing attaches one qualification: the skill does this "without treating channel permissions or frequency controls as interchangeable", so the permissions and frequency controls of email and SMS are kept distinct.